**Q: When editing a Claude Tag Bundle credential, do I have to resend the secret every time?**

Only in two cases. Update Bundle Credential in Anthropic's beta Organization API requires the secret if the update lets the credential match requests that it did not match before, or if it changes a setting in `auth`.

```
POST /v1/organizations/claude_tag/bundles/{bundle_id}/credentials/{credential_id}
```

A field you leave out is unchanged, and the credential keeps its identifier through the update. The request is all or nothing: if any field is refused, no field is stored. One group of credentials is edited elsewhere, since a credential whose `read_only` is true is changed in claude.ai.